The Allotrope Simple Model, abbreviated ASM, is a standard built on JSON for representing data from laboratory instruments with semantic consistency. Anthropic's knowledge-work-plugins repository on GitHub describes it in an ASM schema overview, a reference file that belongs to the instrument-data-to-allotrope skill. That skill is one part of the bio-research plugin, which bundles MCP server integrations and analysis skills for life science researchers.